**Questions and answers for administrators: the 2026 Claude Enterprise activation credits**

The Claude Enterprise per-seat activation credits, announced by Anthropic on June 2, 2026, were $1,000 grants of usage credit for eligible new Claude Code and Claude Cowork users on usage-based Claude Enterprise plans. These answers cover how the promotion was set to affect an organization's setup and billing.

**Did an organization need to opt in?**
It did not. Enrollment happened automatically, and the promotion called for no setup by an admin.

**When was the promotion open, and how many people could it cover?**
The stated window was June 2 to July 2, 2026. Each organization could have up to 10,000 seats covered. Terms applied.

**Could one person's credits pay for a teammate's work or for other usage?**
No. The $1,000 paid only for the Claude Code and Cowork usage of the user who received it.

**In what order were credits and regular charges applied?**
The credits came first. They were used before metered billing, meaning the plan's normal charges for usage.

**Did the credits last only until July 2?**
Two separate periods were involved. July 2, 2026 was the end date of the promotion, while the credits had their own lifetime and were set to expire 90 days after being issued.

**What happened when a user spent the whole $1,000?**
From that point, usage was billed as normal.